**Using `--debug-file` to confirm a stream idle timeout**

`claude --debug-file ./claude-debug.txt` runs Claude Code with its debug output going to `./claude-debug.txt`. It is the way to confirm the cause when turns fail after long thinking behind a Claude apps gateway. Have a developer reproduce the failure with that command, then search the file for this line:

```text
Error streaming, falling back to non-streaming mode: Stream idle timeout - no chunks received
```

Finding the line confirms that the failure is a stream idle timeout.